At a university research lab, staff sign in through a slow browser-based SSO flow that often takes more than a minute. Their token script keeps running out of time before they finish, and the administrator, Tomás, wants to give it longer.

The script is a credential helper for Claude Desktop on 3P: an executable, set with `inferenceCredentialHelper`, that prints an inference token to stdout. Every run is limited by `inferenceCredentialHelperTimeoutSec`, measured in seconds. The default is 60 and the highest allowed value is 600. Tomás can raise it to three minutes:

```json
{
  "inferenceCredentialHelper": "/opt/corp/bin/corp-cred-helper",
  "inferenceCredentialHelperTimeoutSec": 180
}
```

A longer limit doesn't help runs that recover a session mid-turn, where `CLAUDE_HELPER_CONTEXT` is `mid-session-refresh`. Those runs are also capped at 20 seconds.